**Q: With the Zoom Video SDK for Linux, my understanding is that an injected video source or a virtual mic is supplied through the session context that goes to `joinSession`. True?**

A: True. `ZoomVideoSDKSessionContext` holds four pointers for custom media:

```cpp
IZoomVideoSDKVideoSource* externalVideoSource;
IZoomVideoSDKVirtualAudioMic* virtualAudioMic;
IZoomVideoSDKVirtualAudioSpeaker* virtualAudioSpeaker;
IZoomVideoSDKVideoSourcePreProcessor* preProcessor;
```

`externalVideoSource` points to an `IZoomVideoSDKVideoSource`, the video source for injection. `virtualAudioMic` points to an `IZoomVideoSDKVirtualAudioMic`, the virtual microphone for audio injection. `virtualAudioSpeaker` points to an `IZoomVideoSDKVirtualAudioSpeaker`, the virtual speaker for headless use, and `preProcessor` points to an `IZoomVideoSDKVideoSourcePreProcessor`, which handles video preprocessing.